Wordy answers, lengthy reasoning and long explanations of failure all add output tokens to a Claude API bill, and each has its own remedy. Wordy answers call for a prompt that states the exact shape wanted, preferably with a sample. Lengthy reasoning is reduced through effort, set with `output_config.effort` where the model exposes that parameter. Explanations of why the model cannot continue are avoided by registering a stop sequence that ends generation early. None of the three problems is a job for `max_tokens`, which exists purely as a backstop.